Giving an artifact Anthropic's look-and-feel is the purpose of one skill listed in the Claude plugin marketplace on claude.com. It works by applying Anthropic's official brand colors and typography, and the listing extends it to any sort of artifact that may benefit from that appearance. The skill is named brand-guidelines, and it is part of the Document Skills plugin.